A freelance developer is testing a Claude Code plugin catalog on her laptop before pushing it to GitHub, and she would rather not hand-write JSON for each stage.

`claude plugin marketplace add` builds the marketplace source, the object that says where `marketplace.json` is fetched from, out of whatever string she passes. A path to a directory produces a `directory` source, and a path to a `.json` file produces a `file` source. Each has a single `path` field. The forms `owner/repo`, `owner/repo@ref`, and `owner/repo#ref` produce a `github` source.

```bash
claude plugin marketplace add ./my-marketplace
claude plugin marketplace add ./my-marketplace/.claude-plugin/marketplace.json
claude plugin marketplace add acme/plugins@v2
```

These are alternatives, since a user can register only one marketplace per `name`. For a `file` source, Claude Code takes the directory two levels up as the marketplace root, so the file belongs at `<root>/.claude-plugin/marketplace.json`.